# Decision Guide: How Assembled Divides Work Between AI and People

Assembled's product, Assembled Assist, uses Claude to help support teams share cases between AI agents and human agents. Co-founder John Wang frames the design around three decisions. His starting observation, in Anthropic's case study of the company, is that "even the leading AI companies still use human agents for their own support," and he holds that the goal is to transform how humans work, not to replace them.

**Decision 1: Which tasks should AI handle?** Assist categorizes tickets dynamically with Claude, using meta-prompting that adapts to each customer's unique taxonomy of ticket categories. The share automated can be large. Thrasio automates over 50% of its support tickets with Assist, which the case study says led to nearly $2m in cost savings and a 50% decrease in full resolution time.

**Decision 2: How should cases be escalated?** Assist routes intelligently between AI and human agents on two signals, the complexity of the case and the sentiment of the customer.

**Decision 3: Where does human expertise add the most value?** Wang lists this as a focus alongside the other two. Assist acts as a copilot as well as an agent, and its Claude-based capabilities include real-time response generation and enhancement.

Global scale adds a further consideration. Wang called support time-consuming and expensive work, especially worldwide, and said Assembled was working on leveraging LLMs to take language barriers out of global support delivery. The case study describes the company's aim, through its work with Anthropic, as changing customer support from a cost center into a strategic advantage.